Developers who already build Messages API requests for the Claude API can keep the same body shape on Amazon Bedrock, along with standard SSE (server-sent events) streaming. The address and the model ID are Bedrock's own. A model is named like `anthropic.claude-opus-5-5`, and requests go to `https://bedrock-mantle.{region}.api.aws/anthropic/v1/messages` with the AWS region filled in. This is the `bedrock-mantle` endpoint of Claude in Amazon Bedrock.